**Briefing: questions and answers on the Definely plugin**

*Where is Definely listed, and for whom?*
It has an entry among the plugins in the Claude marketplace, where the tagline reads "Structured contract review tools for legal teams." Definely can be added to Claude from that entry.

*What does it claim to provide?*
The listing states that Definely's MCP (Model Context Protocol) server gives AI assistants access to contract structure, and it describes that access as live and deterministic.

*Which tools handle getting a document ready?*
Uploading and preparation have one tool each, named `definely_upload_document` and `definely_prepare_document`.

*Are there tools for proofing?*
Three tools deal with proofing and issues. They are `get_proof_summary_for_document`, `get_proof_issues_in_this_section` and `get_issues_list`. The first two differ in scope, with one named for a document and the other for a section.

*What can be searched for in the vault?*
Five tools include "vault" in their names, and those names refer to precedent, documents and items. Two look things up by name: `find_document_in_vault_by_name` and `find_items_by_name_in_vault`. Another two search by similarity: `find_similar_precedent_in_vault` and `find_similar_items_in_vault`. The remaining one is `find_precedent_in_vault`.